**Q: I copied the allowlist from our webhook receiver (`160.79.104.0/21` and `153.61.216.0/21`) to the host that Anthropic downloads files from. Will the same rules work there?**

Only in part, because file downloads use a different second range. When Anthropic services download files, the request comes from one of these:

```text
160.79.104.0/21
153.61.208.0/21
```

Webhooks and connectors share the first range but pair it with `153.61.216.0/21`. Your copied list therefore misses any download that originates in `153.61.208.0/21`.

You can add `153.61.208.0/21` on the file host, or allow `153.61.208.0/20`, the larger Anthropic outbound range that contains both `153.61.208.0/21` and `153.61.216.0/21`. Keep `160.79.104.0/21` in either case, since downloads can come from it as well.